**`platform.claude.com/data-controls/retention` on Claude Platform on AWS**

The Data retention page of the Claude Console, at `platform.claude.com/data-controls/retention`, contains two items for Claude Platform on AWS organizations. One is the **Encryption keys** section, where the Admin role registers AWS KMS keys; it displays while **Organization** is chosen in the dropdown menu at the top. The other is the **HIPAA compliance** card, which needs the Admin role and is offered to organizations that have an active private offer.